**Which principal goes in the KMS key policy so Anthropic can use our key?**

For customer-managed encryption keys (CMEK) with AWS KMS on Claude Platform or Claude Enterprise, the principal is an IAM role that belongs to Anthropic:

```json
"Principal": {
  "AWS": "arn:aws:iam::915198916910:role/anthropic-cmek-client-us"
}
```

The role appears in two statements of the policy: one allows `kms:Encrypt` and `kms:Decrypt` under a condition on your Anthropic organization ID, and the other allows `kms:DescribeKey`.

Take the role ARN only from Anthropic's published documentation for CMEK with AWS KMS. Never use one that arrives by email or chat. An organization whose Claude Console sidebar shows "Account managed by AWS" follows a separate CMEK setup.